A finance analyst at an electronics retailer builds a spreadsheet showing what each request to two candidate models costs, and he is ready to recommend the lower figure for the shopping assistant.

Anthropic's commerce agents guide, written by Ali Shazal and Matthew Koen (September 2, 2026), advises a different unit: cost per completed task rather than per model call. An agent may take several model turns to finish one task, and a cheaper model that needs more turns, or fails more often, is not cheaper. The analyst should compare what each candidate spends to complete a task.

If the results are close, and the cost fits the retailer's per-task economics and latency, the guide recommends choosing intelligence. Its reason is that quality drives adoption and retention, and it leaves room to build for the next 6 months as models become better.